Rahul works on a telecom provider's Android app. The business team wants the support options to come from a campaign, and a customer may move from a text conversation to a video call. Rahul needs a sequence for picking the channel and for switching when another one is already active.

The Zoom Contact Center Android SDK handles this with campaign mode. The lifecycle guide in the partner-built Zoom plugin, from Anthropic's knowledge-work-plugins GitHub repository, describes four steps:

1. Request campaigns with the campaign API key.
2. Select a channel from the campaign metadata.
3. Reinitialize the service using a campaign-mode item.
4. Release or end conflicting channel services before the switch.

Although it is listed last, the fourth step applies before a switch happens. If the chat service conflicts with video, Rahul's code should release or end it first.